On an unreliable train connection, a mobile developer named Jonas checks a long test run he started from Claude Code and finds it stuck with a note about the connection. The run is an MCP task, a long Model Context Protocol tool call handled by the MCP server, and its `/tasks` entry tells him which fix to apply. Both fixes happen in `/mcp`.

- `reconnecting…`: if it remains, reconnect the server from `/mcp`.
- `server '<name>' did not reconnect within 300s`: reconnect from `/mcp`.
- `needs a sign-in to <server>`: sign in from `/mcp`.
- `server '<name>' asked for a sign-in, and none was accepted within 300s`: sign in from `/mcp`.

While such a message shows in `/tasks`, the job may still be running and Claude Code keeps checking. The `300s` messages stay on the entry even once contact is back.